Simon Last is the Notion co-founder who leads the company's AI efforts. In Anthropic's Claude Managed Agents case study on Notion, the collaborative AI workspace, he states the company's aim in these words: "We want to automate busy work out of knowledge work and free up humans so they can do more high-value activities."